An engineer at a logistics firm is writing a shell script that pulls spending per model for a route-summary tool. The URL contains `group_by[]`, and a bare curl command lacks two things the call needs.

Claude Platform's Usage and Cost Analytics API is in beta. With curl, every request needs the header `anthropic-beta: analytics-usage-cost-2026-08-24`, and curl needs `--globoff` for the `[]` in parameter names. This example fits a Console organization using an Admin API key, with `START` holding the range's start:

```bash
curl --globoff \
  "https://api.anthropic.com/v1/organizations/analytics/cost?starting_at=$START&group_by[]=model" \
  -H "x-api-key: $ANTHROPIC_API_KEY" \
  -H "anthropic-beta: analytics-usage-cost-2026-08-24"
```

Moving the script to an SDK or the `ant` CLI removes some of this work, because they send the beta header and fetch further pages for you. In PHP the extra pages come through `pagingEachItem()`, and in Ruby through `auto_paging_each`.